**Review checklist for a Claude for Manufacturing config profile**

The config profile is the record of plant configuration that the skills of the Claude for Manufacturing plugin read. Its contract, `config-profile.md` in the onboarding skill's reference folder, sets rules that can be checked one by one.

- **Headings and field names match the contract.** Skills locate information by heading match, which is why no plant may edit these names.

- **The file sits at `profile_path`.** The `## Plant context` block must not be in the export folder, in a shared or synced folder, or in any file that a repository commits. The path it was written to has been stated.

- **An older profile has been handled by a reconfigure.** If one lived in `CLAUDE.local.md` or the project's memory, the reconfigure reads it there and writes the new files.

- **No rate value appears in the setup file.** Lines under `### Commercial rates` give each rate's state only, and `plant_setup.py render` refuses a value. On the private rates page, the readable view likewise shows states and no numbers.

- **Every setup and tool-change figure has a basis.** In `### Machining data` the basis is `measured` or `assumed`. An estimator's ballpark is entered as `assumed`, and confidence in typing it does not make it measured. Whenever an assumed figure accounts for a variance, it is named.

- **A deferred variance flag threshold is marked as a default.** The line reads as follows, and each flag raised on it repeats the point:

```markdown
- **Variance flag threshold:** 15% - default, not plant-set
```